**`confirm:previousField` and `permission:toggleDebug` in Claude Code**

`confirm:previousField` and `permission:toggleDebug` are Claude Code keybinding action names that have no effect. Neither has a default key, and Claude Code doesn't respond to either one. They are still accepted names, so a `keybindings.json` file (the shortcut configuration at `~/.claude/keybindings.json`) that mentions one of them remains valid.